**An impatient retry collides with itself**

A research assistant for investment analysts retries any call that seems slow. During a long answer the retry timer fires, and the duplicate call comes back as a 400 error while the original is still working.

This assistant runs on message threads, the Messages API beta (header `message-threads-2026-08-12`) in which a continue request sends only new messages plus `previous_message_id`, the `id` of the prior response. If another continue request from that same `id` is still running, the API returns 400 with `error_code` `thread_continue_in_flight`. The other request is usually the client's own earlier attempt.

One option is to let the first request finish and continue from the response `id` it returns. The other is a replay, which means sending the entire conversation with `system` and `tools` in a new request that sets `"thread": {"type": "create"}`.